Every Friday, someone at a robotics lab types Claude usage numbers into a slide by hand. A developer offers to automate it, and a colleague tells her to "get an Analytics API key" for the lab's Claude Enterprise organization without explaining what that is.

An Analytics API key is an Enterprise Admin API key whose single scope is `read:analytics`. The name describes a key that holds that scope and nothing else. It is created the same way as any Enterprise Admin API key, in claude.ai under **Organization settings**, on the **API** page.

One prerequisite comes before the key: the organization has to get access to the Claude Enterprise Analytics API first. She also needs the right person. An organization owner can select only Compliance API scopes, so she takes the `read:analytics` request to the primary owner, who can select any scope.